**An agent that stalls at its first shell command**

A data engineer at a bike-share company creates a blank agent to summarize trip logs. He starts a session on the team's self-hosted Claude Managed Agents server and sends a request. As soon as the agent tries to run a shell command, progress stops.

The likely cause is the environment he selected. On a self-hosted server, a blank agent's built-in tools, such as `bash`, run on a worker, and a worker polls an environment. If no worker is there, the first tool call waits until one runs it.

He should select an environment that a worker is polling when he creates the session. An administrator can tell him which one qualifies, because administrators see an environment's workers on its **Workers** tab in the console, the server's browser interface.